**"Extension not detected" in Claude Code's Chrome integration**

"Extension not detected" is the situation where Claude Code can't find the Claude in Chrome browser extension. Work through these checks in order:

1. Open `chrome://extensions` and confirm the extension is installed and enabled.
2. Run `claude --version` to confirm Claude Code is up to date.
3. Make sure Chrome is running.
4. Run `/chrome` and select "Reconnect extension" to re-establish the connection.
5. If none of that helps, restart both Claude Code and Chrome.